**My agent loop can only handle one tool call per response. How do I stop the Claude API from returning several at once?**

What you're seeing is parallel tool use, and you can turn it off. Set `disable_parallel_tool_use: true` in the `tool_choice` field of your request. The setting goes inside `tool_choice`, not at the top level of the request body. The option has been in the Claude API since October 3, 2024.

With it set, Claude uses at most one tool. Note the wording: "at most one" is a ceiling, so your loop should cope with a response containing one tool call and with a response containing none. It no longer has to handle several together.